**Can my Claude Messages API conversation open with a system-role message?**

*I'm porting a chat app and I always put `{"role": "system", ...}` at index 0 of the messages list. I saw that Claude accepts system-role messages now, so can I keep doing that?*

No. The Messages API accepts `role: "system"` entries in `messages` on supported models, but they are meant for instructions added partway through a conversation. A system message that carries content cannot be the first entry in the array. Instructions that apply from the very start go in the top-level `system` field, which sits ahead of every message. Move your index-0 text into `system`, and save system-role messages for instructions you discover you need later in the session.